Every tiny wobble is highlighted in the spreadsheet that tracks prompt experiments for a bike shop's Claude-powered repair booking bot, so the shop owner cannot tell which attempts mattered.

The final report of `/claude-api hillclimb`, the workflow for improving an app against a fixed eval, solves this with a per-round table. Each row holds:

- the round
- a one-line description of the change
- the train score, from the cases read while iterating
- the test score, from the held-out cases
- the guardrail columns, each with its ratio to baseline

Flags go only on deltas that clear noise. Smaller movements are suppressed or greyed out, which draws the reader's eye to what actually moved. For the booking bot, a round that reworded the greeting and shifted nothing measurable would stay in the table with its deltas unflagged.